Custom visuals inside a Zoom meeting, made with the Zoom Apps Layers APIs, are the subject of a guide called "Immersive Experiences". Shared app state and interactions within a meeting are treated in "Collaborative Apps", and Zoom Apps that run directly in meeting and webinar contexts are treated in "In-Meeting Apps". The three guides are found through the use-case index of `zoom-general`, the cross-product skill of the Zoom plugin for Claude in the anthropics/knowledge-work-plugins repository.